**`openssl verify` printed something other than `OK` on my Docker Compose MCP tunnel (Claude Enterprise). Setup passed, though. Carry on with the new CA?**

Stop there, and revoke nothing. When you switch to a certificate authority (CA) that setup added, this command is the gate, run with OpenSSL 3 from the deployment directory on the first host:

```bash
sudo openssl verify -no-CApath -no-CAstore -CAfile data/ca.crt data/tls.crt
```

It asks whether the stored CA in `data/ca.crt` signed the stored server certificate in `data/tls.crt`. The only result that lets you continue is `OK`, whatever setup reported. On a research preview tunnel, this procedure applies from release 3.0.0 onward.